**Two Claygent Workflows Compared**

Claygent is the AI research agent in Clay, a sales outreach platform. For customers it helps build and enrich lead lists, and it sits alongside a data organization feature that narrows broad CRM (customer relationship management) segments into targeted lists and a feature that generates personalized content for cold calls and email campaigns. Anthropic's case study of Clay describes two workflows that pair Claygent with Claude, one for outreach and one for Clay's own staff.

| | Personalized email | Market landscape categorization |
|---|---|---|
| Purpose | Outreach to a prospect | Internal use at Clay |
| Starting point | A prospect | URLs of relevant tools, parsed from Slack messages |
| What is scraped | The public web, for thought leadership such as podcast appearances, blog posts and media mentions | Information about the tools |
| Next step | A tailored prompt with instructions on tone and examples of good copy | Categorization by Claude |
| Output | A highly personalized email that references the lead's thought leadership | A Notion database |

Both workflows gather material by scraping and then process it, but the first ends in writing and the second in sorting. Yash Tekriwal, Clay's Head of Education, gave the email workflow as an example of Claude's capabilities.

Feedback on email quality came from customers, who can choose their model on Clay and who particularly embraced Claude 3 Haiku. They often reported that Claude performed best for reliable, personalized email messaging. According to Mishti Sharma, Head of Product Marketing, customers regularly mentioned that emails generated with Claude "sound more human and natural as compared to those written by other LLMs" (large language models).